**Q: Before Claude apps gateway can use Claude on Bedrock, don't I have to turn on model access and then wait for approval?**

Not in commercial AWS regions, where Amazon Bedrock enables model access by default. The gateway's IAM policy gives it permission to call Bedrock, and one account-level gate remains after that: Anthropic's use case form, which is submitted once.

If nobody in your AWS account has submitted it yet, open the Amazon Bedrock console, go to the Model catalog, select an Anthropic model and fill in the form. There is no waiting period, because access is granted immediately after you submit. If someone in the account has already completed it, you don't need to repeat it for Claude apps gateway.